Wen, a graduate student in history, drags several scanned archive transcripts into a Claude chat, adds a long question, and presses send. Instead of an answer, she gets this: "Your message will exceed the length limit for this chat. Try attaching fewer or smaller files or starting a new conversation." She first assumes she has used up her allowance for the day.

This is a different problem, a Claude length limit error. It occurs when a message to Claude exceeds the maximum input length allowed. The error concerns the size of the message, which has to be shortened before it can be sent. The error text names the options: attach fewer files, attach smaller files, or begin a new conversation. Wen removes all but the two transcripts that matter for her question and sends the shorter message.